**Reviewing a colleague's Python PR for Claude Managed Agents. The `agent` argument to the session call is a dictionary with a `version` key. What's that doing there?**

It identifies which version of the agent the session is tied to. When a Messages API loop is ported to Claude Managed Agents (beta), the session can reference its agent by two values, the ID and the version, both read from the object that `client.beta.agents.create()` returned. A separate `environment_id` argument connects the session to an environment.

```python
session = client.beta.sessions.create(
    agent={"type": "agent", "id": agent.id, "version": agent.version},
    environment_id=environment.id,
)
```

So check three things in the review: `"type"` is `"agent"`, `id` and `version` come from the intended agent, and `environment.id` belongs to the intended environment.